A developer tuning a Claude agent that reconciles invoices has two ways to test it. One returns a bare score. The other also saves each tool call and the vendor notes that the agent wrote and later reused. The bare score is simpler to read, so he leans toward it.

For hill-climbing, the practice of changing an app and rerunning a fixed eval round after round, the second is preferable because its mechanism is inspectable. He can see why a variant, one tried version of the agent, won: the tool-call trace or the reused notes show what changed in its behavior. The bare score gives a black-box delta, a difference he can't attribute to a cause and that may not generalize. Given a choice of eval or slice, he should favor the one that exposes such evidence.